**Cost analysis with the Usage & Cost Admin API**

The Usage & Cost Admin API supports three kinds of cost analysis for the Claude API. It retrieves detailed cost breakdowns by service type, it lets you monitor spending trends across workspaces, and it provides the data for reports in finance and chargeback scenarios. The financial figures come from its Cost API endpoint and are in USD. Priority Tier costs are billed under a different model and never appear in that endpoint.